A flower-delivery service is writing a change ticket to move its route-planning agent to the newer-looking Bedrock endpoint that a colleague called "mantle." The reviewer asks what else shifts with it.

On a self-hosted Claude Managed Agents server using the `bedrock` provider, the switch is `inference.api` (`CMA_INFERENCE__API`). Its default is `invoke_model`. Setting it to `messages` changes three things:

- **Endpoint:** calls go to the Claude in Amazon Bedrock (`bedrock-mantle`) endpoint.
- **Model ID prefix:** the default `inference.model_id_prefix`, the text placed before each model ID, becomes `anthropic.` rather than `us.anthropic.`.
- **Permissions:** the server's AWS role needs `bedrock-mantle:CreateInference` in place of `bedrock:InvokeModel` and `bedrock:InvokeModelWithResponseStream`.

The ticket should therefore include the role update alongside the settings edit, plus a check of any prefix that someone set explicitly. `inference.api` applies only to `bedrock`.